Priya runs a small recruiting firm and is building an agent that researches candidates. She has two worries: that it will keep revising its work forever, and that it will email someone on its own.

The launch-your-agent skill, a Claude Code skill in Anthropic's GitHub repository anthropics/launch-your-agent, covers both in question 6 of its founder interview, "What must it never do?" It treats them as quiet defaults, with no discussion. The endless loop is prevented by the Outcome, the Claude Managed Agents object that defines what "done" looks like. Its `max_iterations` setting defaults to 3 and is the built-in stop condition. The emailing worry is a behavioral never-do, so a line such as "never contact anyone" goes into the agent's `system` prompt right away, because that is cheap.

On cost, the skill tells Claude to mention once that a run costs cents and to include no spend-limit step.